`client.messages.create` sends a message to Claude when `client` is an `AnthropicBedrock` instance from the Anthropic SDK for AWS Bedrock (`@anthropic-ai/bedrock-sdk`, for TypeScript and JavaScript). The call below passes `model`, `messages` and `max_tokens`, and it is awaited inside an async function. It assumes AWS credentials that the AWS Node SDK recognises.

```js
import { AnthropicBedrock } from '@anthropic-ai/bedrock-sdk';

const client = new AnthropicBedrock();

async function main() {
  const message = await client.messages.create({
    model: 'global.anthropic.claude-sonnet-5-6',
    messages: [
      {
        role: 'user',
        content: 'Hello!',
      },
    ],
    max_tokens: 1024,
  });
  console.log(message);
}

main();
```